# Code review: a draft `SKILL.md` for a messaging service

The following draft belongs to an Agent Skill, a package of instructions that Claude reads when a request calls for it. The service in it, `api.example.com`, is a placeholder.

```markdown
## Fetching message data

If you're doing this before August 2025, use the old API.
After August 2025, use the new API.

Call the URL and pull each box from the response.
Then call the next API route and retrieve each element.
```

**Comment 1: remove the dated instruction.** The first two lines are time-sensitive and will become wrong. A Skill should leave out information that goes out of date.

**Comment 2: keep the history, but move it.** Describe today's approach under "Current method" and place the deprecated one in an "Old patterns" section. The historical context remains available without cluttering the main content.

**Comment 3: settle on one word per concept.** The draft says "URL" and "API route" for one thing, "box" and "element" for another, and "pull" and "retrieve" for a third. Choose "API endpoint," "field" and "extract," and use them throughout. Claude parses and follows instructions more easily when the terms stay the same.

Suggested revision:

```markdown
## Current method

Use the v2 API endpoint: `api.example.com/v2/messages`

Call the API endpoint and extract each field from the response.

## Old patterns

<details>
<summary>Legacy v1 API (deprecated 2025-08)</summary>

The v1 API used: `api.example.com/v1/messages`

This endpoint is no longer supported.
</details>
```

The revision still contains a date, but it labels a past deprecation. No instruction depends on when the Skill is used.